`VaultIDs` is a `[]string` field of `anthropic.BetaSessionNewParams` in the Anthropic Go SDK. It attaches one or more vaults to a Claude Managed Agents session. A vault holds the credentials for MCP servers, which is why the agent object declares an MCP server by name and URL only and carries no auth. The field is set when the session is created with `client.Beta.Sessions.New`.

```go
session, err := client.Beta.Sessions.New(ctx, anthropic.BetaSessionNewParams{
    Agent:         anthropic.BetaSessionNewParamsAgentUnion{OfString: anthropic.String(agent.ID)},
    EnvironmentID: environment.ID,
    VaultIDs:      []string{vault.ID},
})
```